Lena's employer keeps its internal services on GitHub Enterprise Server. Midway through a cloud session in Claude Code on the web, she realized that she needed a second repository and asked Claude which ones she could add. She wanted the company's own repositories to be among the choices.

That became possible in Claude Code 2.1.334, released December 1, 2026. Asking Claude in a cloud session which repositories you can add was improved so that the list could include GitHub Enterprise Server repositories. The condition was that you had connected your account there.

So Lena first connects her GitHub Enterprise Server account. She then asks Claude in the cloud session something like "Which repositories can I add?", and the answer can include the ones on her company's server. If they don't appear, that account connection is the first thing to check.